**Q: We use Claude Managed Agents heavily, dreams included. If I turn off Anthropic Human Review, I figure only new work is affected and existing sessions carry on. Correct?**

That assumption isn't safe. Turning off Anthropic Human Review, the review by Anthropic's approved team of what automated safety monitoring finds, can stop both new and existing Claude Managed Agents sessions in the workspace. Sessions run with review off only under a limited set of conditions.

For the dreams feature the rule has no exceptions: dreams don't run in any workspace that has Anthropic Human Review off, and turning review off stops them. That includes workspaces using Enterprise Frontier Safeguards, where review is always off.